Omar asks Claude Code to put a podcast recording into his audio-hosting product through its connector, and nothing lands. An upload in Claude's file transfers (an experimental MCP extension) takes two calls to the MCP server, with the file sent to storage between them, so his logs show where it stopped.

If the server received no call at all, he checks its address against his Connectors Directory listing, which must match exactly, and the tool's schema against the file argument format.

If the server received the first call but storage received no upload, he looks at the server's reply, called the upload request, which names a target where Claude sends the file. He checks the target URL's host against the requirements, an `include` target against the rules for `include`, and the response against the upload request format.